**`inferenceBedrockRegion` and model availability**

`inferenceBedrockRegion` is the Claude Desktop on 3P key that holds the Amazon Bedrock region for the deployment. Before enabling any Claude models, the administrator checks AWS's list of models by region and confirms that AWS offers the intended models in the region planned for this key. The models are enabled after that check, in the AWS account that hosts Amazon Bedrock.